`user.id` in the OpenTelemetry data of tasks changed meaning with Claude Desktop v20.3155.1 (2026-12-24) for third-party (3P) deployments. Before that release, each task had its own `user.id`. After it, all tasks on a computer shared a single one. Counts of users that are built on this value can fall as a result.